**Design Note: A Portfolio Dashboard as a Claude Artifact**

**Deliverable.** Claude Academy's portfolio performance review workflow ends in an interactive dashboard suited to internal review or client reporting. In the final phase, called Create, the user opens the request to Claude with "Create an interactive artifact", and the artifact that Claude produces is the dashboard. The holdings data has already been retrieved and analyzed in the two earlier phases.

**Components.** The example prompt names five parts:

1. A portfolio summary gives the weighted returns for each period and performance versus the benchmark.
2. Individual position cards show each holding's total return, consensus rating, forward price-to-earnings (P/E) ratio and recent earnings surprise.
3. A waterfall chart shows how much each position contributed to total portfolio return.
4. A scatter plot compares year-to-date (YTD) returns against forward P/E ratios, with the aim of identifying value opportunities.
5. Drill-down capability lets a reader open any holding to see detailed performance metrics.

The drill-down is requested in a sentence of its own:

```
Include drill-down capability for each holding to see detailed performance metrics.
```

**Why interactive.** Claude Academy's other two example workflows produce a 2-page Word investment memo and a 6-slide PowerPoint presentation. The portfolio review uses an interactive artifact, which lets stakeholders explore the data themselves, so that several static reports are not required.

**Distribution.** Artifacts can be shared with other members of your organization. A colleague interested in the overall result can read the summary, while another can drill into a single position within the same dashboard.